Routing a later turn of a Claude API conversation to a different model is not treated as an edit to the history. The preserved-thinking prefix check, which looks for changes ahead of a replayed thinking block, does not compare the `model` field, so the switch cannot fail it. A different test applies instead: the model check, which concerns whether the new model reads thinking from the model that wrote it. Its result is reported as `model_binding_mismatch`.